Who could obtain administrator access while you test the console of a self-hosted Claude Managed Agents server on Docker Compose? The answer is anyone who can reach the sign-in service, and that group can be wider than you. It takes in other machines on your network when Docker Engine is one of certain releases older than 28.3.3, and it takes in the agents' sandbox containers when you use Docker Desktop. The service that hands out these administrator tokens is the release's mock sign-in provider, which is meant for throwaway data and nothing else.